**Q: I came across something called DataRobot Agent Skills for Claude. What is it supposed to cover?**

DataRobot Agent Skills is a plugin listed in the Claude marketplace at claude.com/marketplace/plugins/datarobot-agent-skills. Its listing describes it as a set of DataRobot skills for AI/ML workflows and names nine areas: model training, deployment, predictions, feature engineering, monitoring, explainability, data preparation, App Framework CI/CD, and external agent monitoring. Monitoring and external agent monitoring appear as two separate items in that list. The marketplace page offers an "Add to Claude" button for the plugin.